**How a thinking block remembers what preceded it**

To detect that a system prompt, tool list, or earlier message was altered, the Claude API needs a record of the original content. Claude Opus 5.6 and the other models with preserved thinking supply one: a fingerprint of each thinking block's prefix, kept in its `signature`. A mismatch can yield a 400 error with the wording `is bound to a different conversation`. The mechanism goes by two names, the prefix check and, in the API reference, the conversation check.